**Before forwarding to the sales team**

A general counsel has a draft diligence update in hand, and the head of sales asks to be copied because the target shares some customers. The lawyer wonders whether forwarding it carries a risk.

The brief template in the deal-team-summary skill, part of the corporate-legal plugin in Anthropic's anthropics/claude-for-legal repository, addresses this at the top. It opens with a work-product header, which is set by the plugin config's `## Outputs` section and differs by role. A warning follows:

> This brief aggregates privileged diligence findings and inherits the sources' privilege and confidentiality status. Distribution beyond the privilege circle (including to broader business teams) can waive privilege — confirm the distribution list matches the privilege circle before sending.

The general counsel should therefore check whether the head of sales is inside the privilege circle before adding the name, because a broader business team can fall outside it.